**Session tool runner: what it handles and when to upgrade**

The session tool runner ships in the Claude SDKs for Python, TypeScript and Go and executes custom tool calls from Claude Managed Agents for you. It skips denied and closed calls, serves subagents, reconnects, and retries its sends. Version matters: the runner or environment worker of an older SDK can run every call, a denied one included. Move to the latest SDK before you set `auto` or `always_ask` on any tool that either one serves.